A solo practitioner faces a research question that would normally eat most of a week, and she worries that a faster tool might hand her citations she cannot trust. Thomson Reuters rebuilt its legal research with that concern in view. CTO Joel Hron said its agents are tuned for "not just search and not just retrieval, but citation validation and verification." The requirement is a system that helps validate citations and surfaces sources clearly, so that professionals can review, verify and apply their own judgment. In Anthropic's July 8, 2026 article, Hron described what customers report: research that "would take dozens of hours" now arrives "in a matter of minutes." The result is a starting point that the lawyer still evaluates, refines and acts on. Hron called deep research "a profound shift in how to think about legal research."